# Spot the bug: four faulty plans for Claude API user profile code

Each plan below handles Claude Platform user profiles, the per-end-customer records with `uprof_` IDs. Find the flaw before reading the fix.

**Plan 1.** "To see who has an open enforcement action (a restriction or ban from Anthropic), filter on `enforcement_status[]=banned`."

*Fix:* This skips restricted profiles. Pass `enforcement_status[]=restricted` as well. Also remember that a profile leaving this list was either deleted or shows no open action.

**Plan 2.** "Exit the paging loop when a response holds fewer than `limit` profiles."

*Fix:* Page size doesn't signal the end, and even an empty response can arrive mid-list. Exit only when `next_page` is `null`.

**Plan 3.** "Blank out the account status and drop the metadata key by sending this Python SDK update."

```python
client.user_profiles.update(
    profile_id,
    external_user_details={"account_status": None},
    metadata={},
)
```

*Fix:* `POST /v1/user_profiles/{id}` rejects `null` in `external_user_details` with a `400`, since those values can be replaced but never cleared. The `metadata` part fails to do its job too. Metadata merges key by key, so an omitted key survives. Deleting one takes an empty string, as in `metadata={"trial_cohort": ""}`, and sending a key with a value overwrites it.

**Plan 4.** "Retrieve the profile, edit `name`, and post the entire object back."

*Fix:* A retrieved profile includes `enforcement_status` and `enforcement_actions`. Anthropic sets both, and an update or create request containing either returns a `400`. Send `name` alone. It replaces the stored value, as `access_type` and each `external_user_details` field do when sent, and unsent fields are untouched.